**Closing the direct-fetch paths around your MCP fetch server**

Routing Web Fetch through your MCP server with `replacesBuiltinTools` leaves three places in Claude Desktop on third-party (3P) where Claude would still fetch pages directly. They are app versions that ignore the key, users whose permission policy omits the server, and Claude Code in the terminal when it follows Enterprise Admin Console settings. One entry removes the tool in those places without taking it from sessions that use your server: `"WebFetch"` in `disabledBuiltinTools`. Repeat that entry in each permission policy that defines a `disabledBuiltinTools` list of its own.